**Can someone walk me through what happens on a single pass of the Ralph Loop plugin? I'm new to this.**

Every iteration of the Ralph Loop plugin for Claude Code follows the same sequence. Claude receives the prompt, which is identical each time. It works on the task by modifying files, and then it tries to exit. At that point a stop hook, the piece of the plugin that catches exit attempts, intercepts the exit and feeds the same prompt in again. Claude then sees its previous work in the files and improves on it. The cycle repeats until the task reaches completion.